An organization that names a tag "Client matter" on the claude.ai tags page, under Organization settings, gets its tag key by lowercasing the name and writing an underscore for the space: `client_matter`. "Cost code" becomes `cost_code` by the same rule. To group a Claude Enterprise report by such a tag, put the key in brackets after a prefix that never changes:

```python
group_by=["tags.claude_project[client_matter]"]
```

That Python SDK argument uses the project tag group-by value, `tags.claude_project[<tag key>]`, from the beta reports by project tag in the Usage and Cost Analytics API.